To have an external key for a different user profile (the object representing one of your customers), add a second resource in the Anthropic Terraform provider instead of editing the first. Editing the binding plans a destroy and re-create, and the destroy step is rejected by the API whenever an active or archived workspace holds the key as its `external_key_id`. Terraform displays the replacement anyway, then the apply stops at the delete, leaving both key and workspace unchanged. This is how `user_profile_id` behaves on `anthropic_external_key`.